**I was planning a nightly job that makes one verification pass over a combined Access Transparency export for all our child organizations. The parent key sees everything, so that works, right?**

The key does reach every enrolled child's transparency log (beta), but verification happens per child. Run a separate verification for each child organization, and give each one its own state.

With `axt-verify`, Anthropic's verifier, mixing organizations produces errors. In `events FILE`, which checks exported events against the log, any event whose `organization_uuid` differs from the UUID passed with `--org` fails verification. Split the export by organization first, then verify each part with its own `--org`. A state file that belongs to another origin, the fixed string identifying each organization's log, is a configuration error with exit status `2`, so keep one `--state` file per child.